**Same channel name, access gone**

During a cleanup, a project manager at an architecture firm deleted `#site-surveys` and created it again under the same name. Since then, Claude in that channel can't reach the firm's Google Cloud storage, and Kofi, the administrator, is asked why.

In Claude Tag, an agent is Claude's identity in one Slack channel, and when a channel is deleted and recreated, the new channel's agent has a new ID. The firm's Google Cloud rules still name the old one. A channel's agent ID can also change when the channel is shared with another workspace in an Enterprise Grid, or when it stops being shared.

In either case, Kofi updates everything that names the agent: the provider's attribute condition, the IAM grants, and any VPC Service Controls rules. He first checks that the new subject starts with his **Subject prefix**.